**Q: I always assumed that splitting a job across several Claude API calls just adds complexity for no gain. Shouldn't Claude do equally well handling the whole thing at once?**

Splitting has a real benefit. A workflow, meaning a predefined series of calls to Claude, breaks a big task into much smaller and more specific subtasks. Each step covers a single area, which lets Claude work more precisely, and focusing on one subtask at a time generally leads to higher accuracy.

For example, a product description job could become one call to outline, one to write and one to check tone. There is a cost: workflows need more upfront planning and design than agents, and they are dedicated to specific types of tasks.